**`external_storage_in_use` error (HTTP 400)**

`external_storage_in_use` is an error code of the Claude API's beta Delete External Storage endpoint, returned with HTTP 400 in `error.details.error_code`. It means that the External Storage is `active` or `draining`, so the delete didn't erase it, and the error message says what to do next. With `draining` storage, the request may still have started a removal that can't be undone. Getting the storage and reading `status.removal_started` shows whether it did.